Tomás, a data engineer, came back from lunch to find that Claude Code had ended its turn partway through a task. While he was away, a prompt had asked for his consent to use Fable usage credits, and nobody had answered it.

This behavior comes from the `dialogExpiry` deadline, which defaults to `"5m"`. On Claude Code v2.1.236 or later, that deadline also applies to the mid-session Fable usage-credits consent prompt in some sessions. The outcome of a missed deadline depends on the dialog. For the Fable prompt, Claude Code ends the turn. For the other dialogs that the setting governs, such as those forwarded to a remote client, it cancels the dialog and continues with its no-action default.

To get more time, Tomás can raise the value in his user settings:

```json
{
  "dialogExpiry": "10m"
}
```